**Guarding a downstream parser against schema mismatches**

Picture a job that extracts fields from thousands of records through the Claude Message Batches API, using structured outputs so each response follows a defined schema. Code that feeds every `succeeded` result straight into a parser can occasionally receive output that does not match, since this happens in rare cases. Models later than Claude 5.5 can signal such a case. The place to look before trusting the result is the message's stop reason.